Two engineers on a live-trivia hosting app disagree about the encryption key they will share with Anthropic. One wants to click through the AWS website in their usual region. The other wants a terminal command, or to recycle a key they already own.

For customer-managed encryption keys (CMEK) on Claude with AWS KMS, every one of these routes is available:

- Create a new key in the AWS KMS console.
- Create a new key with the AWS CLI, using `aws kms create-key`.
- Reuse a key already in AWS KMS by replacing its key policy.

The key can be created in any AWS commercial region, so their usual region works if it is a commercial one. For the lowest latency, the region to use is `us-east-2`. If the reused key already protects Claude data, the replacement policy needs one more statement.